A developer who never connected a personal GitHub Enterprise account may see a Claude Code cloud session halt on a repository hosted on the company's GitHub Enterprise Server instance (Team and Enterprise plans). The repair has two steps: connect the account through the repository picker at claude.ai/code, and begin a new session afterward. The error text that points to this possible cause is "Authentication failed while accessing the repository".